Marisol runs IT for a logistics firm whose cloud estate sits in Azure. Dispatchers and analysts keep asking for Claude as an app on their laptops, and she wants the models to be served through the Microsoft platform her team already manages.

Claude Desktop on 3P (third-party) with Microsoft Foundry fits this goal, and IT administrators deploy it in three stages. The first is setting up Microsoft Foundry: Marisol creates a Microsoft Foundry resource in the Azure portal and deploys the Claude models she intends to serve. The second is choosing an authentication approach, which can be a shared API key, in-app Entra ID sign-in, or a credential helper. The third is configuring the app to use the Claude models on Microsoft Foundry, for example by listing each deployment name in `inferenceModels` and placing the authentication settings in the managed configuration.